**Is a spiffe-helper sidecar mandatory for calling the Claude API with a SPIFFE identity? My team was told there's no way around it.**

It isn't mandatory, unless you write Java. Anthropic SDKs can take a token provider, a piece of your own code that fetches the workload's JWT-SVID (its signed SPIFFE identity token) from the SPIFFE Workload API. With a provider in place, spiffe-helper can go.

The condition is that your application's language needs a SPIFFE Workload API client library. Mature ones exist for Python (py-spiffe) and Go (go-spiffe).

Java is the exception. Anthropic's Java SDK has no support for a token provider, so a Java workload must read its JWT-SVID from a file, such as the one that spiffe-helper maintains.